The Capital Group plugin for Claude includes access to Capital Group's Outlook, which the firm issues twice a year. Users can explore the Outlook inside Claude and then ask follow-up questions that dig deeper into its themes, opportunities and risks. A Capital Group Capital Ideas Pro account is required for the plugin.